An agency builds support chat widgets in PHP for two customers. One customer uses Claude Platform on AWS, and the other uses Claude Models on Google Cloud (Anthropic managed). The developer writing the Composer setup has listed only `anthropic-ai/sdk` and Guzzle, and asks whether anything is missing.

Each project needs one more package. In the Anthropic PHP SDK, two platform clients, both in beta, require an extra library as a soft dependency, a package needed when that particular client is used. `Anthropic\Aws\Client`, for Claude Platform on AWS, requires `aws/aws-sdk-php`. `Anthropic\GoogleCloud\Client`, for the Anthropic managed Google Cloud offering, requires `google/auth`.

```bash
# Project using Anthropic\Aws\Client
composer require "aws/aws-sdk-php"

# Project using Anthropic\GoogleCloud\Client
composer require "google/auth"
```

The developer adds the first package to the AWS customer's project and the second to the Google Cloud customer's project.